**Before I try it: to give my Claude Managed Agents agent a fourth tool, can I send a `tools` array holding only the new one and have it appended?**

No, that would leave the agent with a single tool. On `POST /v1/agents/{id}`, the array fields `tools`, `mcp_servers` and `skills` are replaced wholesale, so whatever array you supply becomes the agent's entire list. Read the agent with `GET /v1/agents/{id}`, take its three existing tools, add the new one, and send all four in `tools`. Include the `version` you read so that a concurrent edit produces a 409 instead of being overwritten. Arrays you omit are preserved, so `mcp_servers` and `skills` can stay out of this request.